**Q: For the mitochondrial percentage I just match gene names that start with `MT-`. That covers mouse samples too, doesn't it?**

No, `MT-` is the human prefix, while mouse mitochondrial genes start with `mt-` or `Mt-`. To handle both species, the data preparation reference in the scvi-tools skill of Anthropic's Bio-Research plugin checks all three prefixes, stores the result in `adata.var['mt']`, and then computes the QC metrics with scanpy (`sc`):

```python
adata.var['mt'] = (
    adata.var_names.str.startswith('MT-') |
    adata.var_names.str.startswith('mt-') |
    adata.var_names.str.startswith('Mt-')
)
sc.pp.calculate_qc_metrics(adata, qc_vars=['mt'], inplace=True)
```

The reference then filters on `adata.obs['pct_counts_mt']`, keeping cells below 20. It uses this step when the mitochondrial percentage is not already present in the data.